**For a trial of a new model, I planned to clone our managed agent and swap just the model ID. Good enough?**

That clone wouldn't match what you'll ship. When you evaluate a model in Claude Managed Agents (beta), give the copy of the agent everything that the real update will contain. That means the new model, your draft prompt changes (system prompt, skills and the messages that you send), and the model settings that you choose, such as `effort`, `speed` and `inference_geo`. Include the advisor too, if the agent has one; an advisor is a second model that the agent consults.

Then run your typical tasks on the original agent and on the copy. Compare three things: results, cost and latency.